**Can the beta be dropped after the turn that fell back?**

No. Say turn three of a Claude API conversation was refused and server-side fallback had another model answer. Turns four, five and later resend the history, and that history includes the `fallback` block from turn three. The API rejects this block with a 400 error whenever the request arrives without the feature's beta. The safe setup is to attach the beta for the whole conversation, so each request carries a `server-side-fallback` value such as `server-side-fallback-2026-07-01`.